Picture an internal tool that shows engineers what each Claude model in use supports, with Claude Sonnet 5.5 among them. The tool needs the model's limits and capabilities in a form that code can retrieve. Claude Platform has an interface for querying exactly this information programmatically, and the tool's author would use it for Claude Sonnet 5.5: the Models API.